**Four misconceptions about building Agent Skills, corrected**

Agent Skills give Claude task-specific instructions (`SKILL.md`) along with optional files and executable scripts. These beliefs lead authors astray.

**"Claude can write the code, so shipping a script adds nothing."** A pre-made utility script has four benefits even when Claude could have produced it. It is more reliable than generated code. It saves tokens, since the code does not have to be included in context. It saves time, since no code generation is required. It also keeps results consistent across uses.

**"Claude has to read a script before using it."** An instruction file can simply reference the script, and Claude can run it without loading its contents into context. Running is the preferred choice for most utility scripts, being both more reliable and more efficient.

**"Any plausible number will do for a setting."** A Python line like `TIMEOUT = 47` or `RETRIES = 5` invites the questions "Why 47?" and "Why 5?" and answers neither. Such magic numbers are called voodoo constants, after Ousterhout's law, and they should be avoided. Justify and document each configuration parameter. An author who does not know the right value leaves Claude with no evident way to work it out.

**"My file layout is obvious, so I can skip watching Claude use it."** Iteration should rest on observation, not assumption. If Claude reads files in an order you did not expect, the structure might be less intuitive than you believed. If Claude fails to follow references to important files, those links might need to be made more explicit or prominent.